Phases C and D of Task 5 (Report Assembly) in Anthropic's initiating-coverage skill each have a stated expected result. Phase C, which adds the Financial Analysis, should complete pages 18-30 of the DOCX report: about 13 pages, 5-7K words, 7-8 charts and 6-8 tables. Phase D, which adds the Valuation Analysis, should complete pages 31-40, amounting to about 10 pages, 3-4K words, 5-6 charts and 4-5 tables.